**Q: Our compliance activity feed shows `claude_insights_report_triggered`. What is being triggered, and by whom?**

That entry means someone started a Smart Report. A Smart Report is an aggregate analysis of your organization's usage over a date range. It can optionally be scoped to one or more directory groups, to the values of a directory attribute, or to product surfaces.

Two kinds of member can trigger one: an organization admin, or a delegate, which is a member the organization allowed to run reports on a limited scope. Claude's Compliance API returns the activity from `GET /v1/compliance/activities`, and the activity always includes `report_id`, the ID of the triggered report, which looks like "insr_01HX...".

```
GET /v1/compliance/activities?activity_types[]=claude_insights_report_triggered
```